An alternative combination, in a measured latency search on a Claude API workload, is a separate set of changes created because some changes can't run together. Incompatible changes are never placed in the same set. Message threads, which stop re-sending the conversation, are an example: a thread excludes certain other changes. The thread goes in one combination and the changes it excludes go in another.